**What's at the top of an ELA plan from Anthropic's `k12-lesson-plan-creation` skill?**

The opening section is "At a glance." It quotes the standard verbatim in a `special` callout, and that is the one verbatim quote in the plan; everywhere else, standards go by code plus a short gist. A one-line lesson arc names the phases with their minutes, so the shape of the period is visible before any detail. The anchor text, the lesson's central text, is listed by title + genre + Lexile if known, or it carries a [suggested] flag. A materials list names each item plainly, for example "Picture cards, 18".